# How to Run the renewal-tracker Skill

These steps cover the renewal-tracker skill in the commercial-legal plugin of Anthropic's claude-for-legal repository. The skill reports on contracts whose cancel-by deadline, the last date for effective notice against a renewal, is near or already past.

**1. See what is coming up.** Run the command with no arguments:

```
/commercial-legal:renewal-tracker
```

This starts Mode 2, the default, which covers the next 90 days.

**2. Read the urgency bands.** Deadlines are sorted into three groups: red for 0–13 days, orange for 14–44 days and yellow for 45–89 days. The bands are half-open intervals, meaning that each boundary day (14, 45 and 90) is counted on one side only, so no deadline appears twice. A deadline 14 days away is orange, and one 45 days away is yellow.

**3. Change the window if 90 days does not suit.** Pass `--days N`:

```
/commercial-legal:renewal-tracker --days 180
```

**4. Check for lapsed windows.** The `--missed` flag runs Mode 4, which lists cancel-by deadlines that went by with no cancellation recorded:

```
/commercial-legal:renewal-tracker --missed
```

**5. Fill an empty register.** The skill works from a renewal register. When that register has no entries and a contract lifecycle management (CLM) system is connected, the skill instructs Claude to offer Mode 3, a scan of the CLM for active agreements with renewal dates, which are then bulk-loaded.

**6. Work through the recommended actions.** The output names the person to ping for each contract, taken from the business owner in its register entry. It also identifies contracts with uncapped renewal pricing, where the team should get leverage before the window closes.